# Troubleshooting: an organization-scoped Developer API key and the workspace header

**Situation.** Your code calls the Claude API with a Developer API key that is scoped to the organization, and you want to confirm that the requests carry every header they need.

**First check: `anthropic-workspace-id`.** This header names the workspace that the request runs in, using an ID such as `wrkspc_01AbCdEfGhJkLmNpQrStUvWx`. It is required with a Developer API key scoped to the organization.

**If you use an official client SDK.** The SDK manages three things automatically: authentication, `anthropic-version` and `content-type`. The workspace header is not among them, so with an organization-scoped key you pass `anthropic-workspace-id` yourself. This is easy to overlook because the SDK handles much else for you, including type-safe requests and responses, streaming, request timeouts, connection management, retries and error handling.

**If you send direct HTTP requests.** No SDK fills in the headers, so compare yours with the full set for this kind of key:

```http
Authorization: Bearer <token>
anthropic-workspace-id: wrkspc_01AbCdEfGhJkLmNpQrStUvWx
anthropic-version: 2026-10-21
content-type: application/json
```

Here `<token>` is the Developer API key, and the workspace ID and version are example values. The `anthropic-version` header, which holds the API version, and `content-type: application/json` are mandatory on direct HTTP requests that call Claude, whichever credential you use.